A university IT technician creates Zoom accounts for visiting lecturers and wants the simplest possible way to pause his script until a lecturer has clicked the activation email, without hanging forever if nobody does.

The polling function from the Zoom plugin's "User and Meeting Creation Chain" use case fits:

```javascript
async function waitForUserActivation(userId, accessToken, maxWaitMs = 300000, pollIntervalMs = 5000) {
  const startTime = Date.now();
  while (Date.now() - startTime < maxWaitMs) {
    const user = await getUser(userId, accessToken);
    if (user.status === 'active') {
      return user;
    }
    await new Promise(resolve => setTimeout(resolve, pollIntervalMs));
  }
  throw new Error(`User ${userId} did not activate within ${maxWaitMs}ms`);
}
```

Here `getUser` is a helper that fetches the user record from Zoom. With the defaults, the check repeats every 5 seconds (5000 ms), and the user object comes back as soon as `user.status === 'active'`. If 5 minutes (300000 ms) pass without activation, the function throws an error. He can pass other values for `maxWaitMs` and `pollIntervalMs`.